**Round six of feedback, without repeating the brief**

Grace raises corporate sponsorship for a regional orchestra and is revising a pitch deck with Claude. Out of habit she keeps a text file with her full brief and pastes it into a fresh chat each time she wants a change. The results drift from one attempt to the next.

That workaround is unnecessary. A Claude conversation holds context across many rounds of feedback on a deck, so Grace can stay in the same conversation and point back to earlier decisions in a few words:

```
Use the same layout approach as the challenges slide.
```

```
Go back to the color we used before.
```

She does not have to start over or explain the project again. Referring to earlier choices this way makes iterations faster and keeps the slides more consistent, and the conversation can run as long as the work requires.